Helena is writing the gallery view for a Windows choir-rehearsal app and wants a dependable recipe for showing the other singers only once their video is really on.

The Zoom plugin's reference for the Zoom Video SDK for Windows (partner-built, in anthropics/knowledge-work-plugins) gives the correct pattern. Inside `onUserVideoStatusChanged`, loop over the users with `GetCount()` and `GetItem(i)` and skip yourself. Take each user's video pipe from `GetVideoPipe()`, confirm it exists and that `getVideoStatus().isOn` is true, and only then subscribe through the canvas, which lets the SDK render into her window. Subscribing before video is ready causes Error 2 (Internal_Error).

```cpp
void onUserVideoStatusChanged(IZoomVideoSDKVideoHelper* helper, 
                               IVideoSDKVector<IZoomVideoSDKUser*>* userList) {
    IZoomVideoSDKUser* myself = sdk->getSessionInfo()->getMyself();
    
    for (int i = 0; i < userList->GetCount(); i++) {
        IZoomVideoSDKUser* user = userList->GetItem(i);
        if (user == myself) continue;  // Skip self
        
        // Check if video is actually on
        IZoomVideoSDKRawDataPipe* pipe = user->GetVideoPipe();
        if (pipe) {
            ZoomVideoSDKVideoStatus status = pipe->getVideoStatus();
            if (status.isOn) {
                // NOW it's safe to subscribe
                IZoomVideoSDKCanvas* canvas = user->GetVideoCanvas();
                canvas->subscribeWithView(hwnd, aspect, resolution);
            }
        }
    }
}
```